**Q: A skill is just text in a markdown file. How much damage could a bad one really do?**

The text is an instruction, and the session has tools that can act on it. In Claude Managed Agents (beta), session tools such as `bash` and `web_fetch` give the contents of a repository skill real reach. Skills can also ship scripts in their directories, and the platform loads whatever it discovers at session start without reviewing it.

So the check falls to you. Before mounting a GitHub repository that takes outside contributions, go through its `.claude/skills` directory and read each `SKILL.md` and the files beside it. Anyone able to commit, including the author of a merged external pull request, could have added or changed a skill there.